Several customer tiers of a contract-bidding tool for landscapers run on different Claude models, each consulting a second model on tricky estimates through the advisor tool (beta). The developer wants one stronger consultant for all tiers without touching the working models, called executors, and without maintaining a table of pairings.

One value covers every tier. Set the `model` in the advisor tool definition to `claude-fable-5-2`, which every executor model accepts as its advisor. The executors stay as they are.

One part of the product needs attention first: an admin panel that prints what the advisor said. A Claude Fable 5.2 advisor returns its advice encrypted, so any code that reads the advice text has to account for that result variant before the change goes live.